The Usage and Cost Analytics documentation page does not list traffic from Amazon Bedrock, Vertex AI or Microsoft Foundry. An application that reaches Claude through one of them should therefore not be assumed to appear in the Usage and Cost Analytics API's reports. The first step is to ask whether that traffic shows up in an organization whose usage reports are reachable with an available credential. If it does not, the profile is built from the application's logged `usage` objects or from the cloud platform's own billing view.